A quality engineer named Reuben reviews a bug fix in Anthropic's Ruby SDK. The new test is green, but he wants proof that it would have caught the bug.

The anthropic-sdk-ruby `CLAUDE.md` requires that a behaviour change comes with a test that fails before and passes after, which is worth saying in the PR. When code is shared, the test covers the beta twin as well. The guide warns about vacuous cases: a lookup table was once mostly deleted under a "covering" test that stayed green because its inputs took a default path.

Reuben also checks the pattern syntax, since one form compares and the other merely binds:

```ruby
assert_pattern { actual => ^expected }  # compares
actual => expected                      # merely binds
```

He asks the author to confirm that the test fails without the fix.